**Q: My app collects what the user types and passes it along in `classifierContext` so that auto mode knows what the person asked for. Is that the right channel in the Claude Agent SDK for TypeScript?**

Send those words as a user message instead. Version 0.3.347 of the Claude Agent SDK for TypeScript updated the description of `classifierContext` to state that the API's own auto mode check doesn't receive it. Anything placed only in `classifierContext` therefore never reaches that check.

The updated description gave the remedy directly: a person's typed words should be sent as a user message. The 0.3.347 entry was an update to the description of `classifierContext`, spelling out this limit.